**`/mcp` in Claude Code**

`/mcp` manages MCP (Model Context Protocol) server connections and OAuth authentication in Claude Code. With no argument, it opens an interactive list. Passing `reconnect`, `enable`, or `disable` with a server name or `all` changes connection state without opening that list.

```
/mcp reconnect all
/mcp disable all
```

`reconnect all` retries every server that failed or needs authentication. In non-interactive mode (`-p`), `/mcp` with no argument prints a text summary of server status.